**Adding a repository for Claude, and why the request may not go through**

Suppose a support-engineering channel in Slack needs Claude to reach another GitHub repository. Tool access of that kind is grouped into a named set attached to the channel or its workspace, and the beta Claude Tag API, open to Claude Enterprise organizations, edits that set. Acceptance isn't automatic, because rules and limits decide which changes the API takes and which it refuses. The named set is a Claude Tag Bundle.